Roofing crews text a job-site assistant to ask about conditions before they climb. When the forecast provider is down, the developer's code catches the exception and hands Claude an empty string, as though the lookup had worked.

The Claude API has a defined way to report a client tool that throws an error while running. Add Claude's response `content`, unchanged, as an `assistant` message, then send a `user` message with a `tool_result` block:

```json
{
  "role": "user",
  "content": [
    {
      "type": "tool_result",
      "tool_use_id": "toolu_01A09q90qw90lq917835lq9",
      "content": "ConnectionError: the weather service API is not available (HTTP 500)",
      "is_error": true
    }
  ]
}
```

`tool_use_id` repeats the `id` of the `tool_use` block in which Claude requested the lookup. `content` holds the error message in place of the usual result, and `"is_error": true` flags the result as a failure.